**Briefing: the Tango plugin in the Claude marketplace**

*What it is.* Tango is a plugin listed in the Claude marketplace, at claude.com/marketplace/plugins/tango. Its listing sums up its purpose in one line: "Search for US Government Contracting Data." The page carries an "Add to Claude" link.

*What the listing claims.* The plugin is built around the Tango server, which the listing describes as a way for AI agents to reach information about federal procurement, meaning the US federal government's purchasing through contracts. In the listing's words, the server "gives AI agents access to reliable, LLM-friendly federal procurement competitive intelligence so that procurement professionals can focus on delivering on mission." LLM stands for large language model. The terms "reliable" and "LLM-friendly" are the listing's own characterization of the intelligence that Tango supplies.

*Who it is for.* That description names two parties. AI agents are the ones that receive access to the competitive intelligence, and procurement professionals are the people meant to benefit, since the stated goal is to leave them free to concentrate on their mission.

*What it provides.* The Tango server offers four tools:

1. `resolve`
2. `search`
3. `search_opportunities`
4. `get_details`

Two of the four names begin with the word "search": the plain `search` tool and the separately listed `search_opportunities` tool. The remaining two are `resolve`, which the listing places first, and `get_details`, which it places last.